The model gateway's log is a diagnostic tool for a self-hosted Claude Managed Agents server on which every turn fails. Check the gateway's address and credential, and read the gateway's log for signs that it refuses part of the request. When the log shows such a refusal, the fix belongs in the gateway, which has to be brought in line with the model gateway requirements for self-hosted Claude Managed Agents.